**Q: Legal Builder Hub freshness defaults?**

The plugin's cold-start-interview skill defines four thresholds, each the maximum age that reference material bundled in a community skill can reach before you are reminded to verify it:

- **Regulatory: 6 months.** Regulators update frequently and enforcement priorities shift.
- **Procedural: 12 months.** Court rules and procedures change more slowly.
- **Stylistic: 24 months.** This category covers house style and formatting templates.
- **Unknown: 3 months.** A skill that doesn't declare its freshness is treated cautiously.

The shortest window therefore belongs to undeclared content and the longest to stylistic material. These values go into your practice profile if you tell the interview to use defaults.